**`clear_at` replaces inject-and-strip**

`clear_at` lets a Claude API reminder apply to one turn while staying in the history. It needs beta `mid-conversation-system-clear-at-2026-08-21`, and the message is appended after the `tool_result` message it concerns:

```json
{"role": "system", "clear_at": "next_user_message", "content": "Cite the file you just read."}
```

It is the fix for harnesses that inject a reminder and remove it later. Removal edits the history, which invalidates later `thinking` blocks on models with preserved thinking such as Claude Fable 5.2 and Opus 5.5+. On Sonnet 5.5, no reminder in any form should follow every tool result.